Quality engineer Noor has been asked to review a change and wants to understand what kinds of checks the project already has, from the smallest pieces up to a complete run. The project is the Claude Code base action in anthropics/claude-code-action, a GitHub Action that runs Claude Code within GitHub workflows.

Its CLAUDE.md describes three kinds of tests. Unit tests cover configuration logic. Integration tests cover prompt preparation. Full workflow tests are kept in this file:

```
.github/workflows/test-base-action.yml
```

Noor can match the change to the right level. An edit to configuration logic points her to the unit tests, and an edit to prompt preparation points her to the integration tests. For the action exercised in a full workflow, she reads `.github/workflows/test-base-action.yml`. The project's command for running tests is `bun test`.